Halfway through linking her agency's project tracker to Claude, Marisol, an Owner on a Team plan, meets three unfamiliar options and is tempted to pick the one that sounds most hands-on.

She is adding a custom connector, a link from Claude to a remote MCP (Model Context Protocol) server, and she has set its sign-in method to "OAuth." Claude now asks how it should identify itself to the server. The options are "Claude's OAuth client (CIMD)," "Automatic registration (DCR)," and "Your own OAuth client." The last one should be chosen only if the server's documentation says it requires a client you register yourself. The tracker's documentation says no such thing, so Marisol chooses between the other two. The same three options appear for those who add connectors on Enterprise plans and for individuals on Pro or Max.